Why is this anomaly score high, or low? How does the model learn? What do the numbers mean? Questions like these about Elasticsearch ML anomaly detection call for an explanation of scores, model behavior and result interpretation. The Elastic plugin for Claude answers them with a skill named elasticsearch-anomaly-detection-explainer, which is separate from the elasticsearch-anomaly-detection skill that creates and manages the jobs.